**Can someone explain in plain words, no code, how a back-and-forth with tools works for Claude on Amazon Bedrock? I don't get when it's supposed to end.**

It runs as a loop in your application, and the stop reason (the value on every response explaining why Claude stopped generating) controls it. Each pass does the following:

1. Send the current messages to Claude.
2. Add Claude's response to the message history.
3. Check the stop reason to see whether Claude wants a tool.
4. If it is `"tool_use"`, run the tools, add the results to the conversation, and start the next pass.
5. For any other value, exit.

So the loop ends the first time Claude stops for a reason other than tool use, such as `"end_turn"`, `"max_tokens"` or `"stop_sequence"`.